An advisor who inherited a household from a retiring colleague asks for a rundown of recent money movements in the client's private funds. He cannot tell whether anyone prepared such a summary before, so he doesn't know how far back it should reach.

In Anthropic's Claude for Financial Advisors plugin, the `/alts-brief` skill reports recent capital calls and distributions over a lookback window. The default is the period since the last brief, or the trailing 12 months if this is the first one. For an unclear case like his, the skill tells Claude to use the trailing 12 months, to say so where the activity is reported, and to ask about it in the brief's close. Claude does not hold the brief while waiting for an answer. The advisor gets a document whose window is stated, with the question at the end.